# FAQ: when a Claude Compliance API 404 does not mean "gone"

**Is a project that returns 404 always deleted?**
No. A project `not_found_error` usually means that the ID does not exist or that the project has been deleted. The Compliance API doesn't return every project in the new projects experience, though, so an existing project can produce the same error.

**Can a cloud session return 404 and succeed later?**
Yes. Remote sessions run in the cloud and have `cse_...` IDs. While a session's `status` is `pending`, it has no transcript, and `GET /v1/compliance/apps/sessions/remote/{session_id}/messages` answers `Remote session not found.` until the session starts. That message also covers a session that does not exist, one that was deleted, and one that belongs to an organization the calling key cannot read, so the message alone doesn't show that waiting will help.

**Does the same waiting logic apply to local sessions?**
It does not. Local sessions run on users' machines and never pass through a provisioning (`pending`) state. `Local session not found.` therefore has no transient form.

**Then is every 404 from a local session endpoint final?**
No, because those endpoints have a second 404 message: `Local sessions are not available.` It is returned, by the list endpoint too, while the local session endpoints are unavailable to your parent organization. It says nothing about any particular session, since it does not depend on the session ID, and it can be temporary.

**Will a new key or an extra scope clear that second message?**
No key, scope, or setting on the customer side changes it.